A backend engineer at a furniture retailer is writing a cleanup job that removes pending invitations from the company's Anthropic organization. She wants each log line to record which invitation was removed, and she needs to know what the reply to a deletion contains.

In Anthropic's beta organization API, Delete Invite is `DELETE /v1/organizations/invites/{invite_id}`, and the object describing a deleted invite is `InviteDeleteResponse`. Two of its fields cover her needs:

```
type: "invite_deleted"
invite_id: string
```

The `type` field gives the deleted object type. For Invites it is always `"invite_deleted"`, which is also its default, so her job can compare against that exact string. The `invite_id` field is a string holding the ID of the Invite, and that is the value to log. A third field, `id`, is deprecated and always has the same value as `invite_id`.